**Q: Our company reaches Claude through Microsoft Foundry, and a sister team uses Google Cloud. Can both of us upload files and reuse them by ID?**

The feature you're describing is the Files API, which stores an uploaded file and returns a `file_id` for later requests. It has stable status on four platforms:

- Claude API
- Claude Platform on AWS
- Claude Models on Google Cloud (Anthropic managed)
- Microsoft Foundry (hosted on Anthropic)

The qualifiers in parentheses are part of the answer. Your team is covered if it uses the Microsoft Foundry offering hosted on Anthropic, and the sister team is covered if it uses the Anthropic-managed Claude Models on Google Cloud. Check which offering each team has before building on the Files API.